**`.with_raw_response` and `AnthropicBedrock` in Python SDK v1.0**

`.with_raw_response` results on the async client of Anthropic Python SDK v1.0 must be parsed with `await`. In the snippet, `response` is the result of such a call:

```python
parsed = await response.parse()
```

`AnthropicBedrock`, the SDK's Amazon Bedrock client, changed in the same release of August 20, 2026. It used to default to `us-east-1` when no AWS region was configured, and it now raises an error in that case.